The cookbook-audit skill's checklist, in the anthropics/claude-cookbooks repository, sets out what a cookbook introduction should contain. It should hook the reader with the problem being solved in 1-2 sentences and explain why it matters in another 1-2 sentences. It should list 2-4 learning objectives as bullet points, in the form of Terminal Learning Objectives (TLOs) and Enabling Learning Objectives (ELOs). The focus should be on value delivered, not machinery built. One sentence on broader applications is optional.